An invoice matching job in Go ran on Claude Opus 4.6 with a fixed token allowance for reasoning. The developer changed only the model id to a newer Opus, and every request now fails with a 400.

The cause is budget-based thinking, sent through the Anthropic Go SDK as `ThinkingConfigParamOfEnabled(budgetTokens)`. On Opus 4.6 and Sonnet 4.6 it is deprecated. On Fable 5/5.1/5.2, Mythos 5/5.1/5.2, Opus 4.7+ and Sonnet 5+ it is removed, and a request that includes it returns a 400.

All of these models should use adaptive thinking, in which Claude decides when and how much to reason. Replace the budget call with this value for `Thinking` in `anthropic.MessageNewParams`:

```go
adaptive := anthropic.ThinkingConfigAdaptiveParam{Display: anthropic.ThinkingConfigAdaptiveDisplaySummarized}
thinking := anthropic.ThinkingConfigParamUnion{OfAdaptive: &adaptive}
```

For the cost-quality control, combine adaptive thinking with the `effort` parameter.